**Q: I connected two MCP servers and the response opened with two blocks I've never seen. What are they?**

They are `mcp_tool_listing` blocks. With the `mcp-client-2026-09-15` beta (Claude API and Claude Models on Google Cloud (Anthropic managed)), a response for which the API fetched tool lists begins with one such block per server fetched. Any code that grabs `content[0]` has to step past them. In Python, working on the parsed JSON response:

```python
content = response["content"]
rest = [b for b in content if b["type"] != "mcp_tool_listing"]

messages.append({"role": "assistant", "content": content})
```

Filter only for reading. The assistant message you send back keeps the unfiltered `content`, listing blocks included.